**What information does a matter file hold in the product-legal plugin, heading by heading?**

The `matter.md` template in the matter-workspace skill of Anthropic's claude-for-legal product-legal plugin has six headings below its title block:

- **Parties** names the client and the counterparty or counterparties.
- **Matter type** gives a category with a one-line rationale.
- **Key facts** takes 2–5 sentences on what the matter is about, who the stakeholders are, what's at stake, and what makes it different from the default playbook.
- **Matter-specific overrides** lists deviations from the practice-level playbook for this matter alone.
- **Related matters** lists each connected matter's slug, with one line on why it is related.
- **Notes on confidentiality** explains a heightened or clean-team level.